**The request bills a profile, yet the Claude API refuses it**

When Anthropic has limited your organization to billing customers in Claude Platform OAuth linked billing (beta), a request that names a user profile can fail because of that profile. Look first at whose organization it's linked to. If it's the one that owns your app, the link holds only during **Testing** status, and you need a customer's profile. Then confirm that the profile has `"access_type": "passthrough"`. Updating that field can need about 10 minutes to take effect. Both problems return `403 linked_billing_required`.